**I'm curious how much polishing the workshop agent is supposed to do. Does it keep looking at the postmortem PDF and tweaking it until the layout is perfect?**

The postmortem-report skill in Anthropic's "Ship Your First Managed Agent" workshop asks for speed instead. The agent is to write one script, run it, and fix it only if it errors, producing a report of two to four pages. It is explicitly told not to render the PDF to images to inspect it. Layout is covered by a separate rule: everything must stay inside the page margins, with the title and any long table cell wrapped rather than left to run off the edge.